**"Fictional and original" in commerce-agents**

Under the heading "Fictional and original", the CLAUDE.md of anthropics/commerce-agents states that no real company, brand, product or person appears in the repository. The only company is ACME and its lines, and every brand, prompt, schema and figure is invented there. Two exceptions are allowed. One is deployment and integration targets, such as the README's "MCP connectors" part and platform and SDK names. The other is CC0 category photos listed in the `IMAGE-CREDITS.md` beside them. The closing instruction reads: "When in doubt, redesign rather than rename."